A technical writer is importing bug reports into Linear and wants headings, lists and code blocks to survive. She isn't sure what format the text fields expect, and she has noticed a second, editor-specific representation of descriptions. The `linear-api` skill reference in Anthropic's claude-tag-plugins repository answers both points. In Linear's GraphQL API, `Issue.description`, `Comment.body`, `Document.content` and `ProjectUpdate.body` are all Markdown. Linear also stores a ProseMirror `descriptionState`, but the reference's advice is to "write Markdown and let Linear convert." She therefore formats each report as Markdown, sends it as the issue's description, and leaves `descriptionState` alone. Comments, documents and project updates that she imports later take Markdown as well.